Pass@k, in the Python code of the Claude Cookbook guide "Enhancing RAG with contextual retrieval" (September 13, 2024), is an average of per-query scores expressed as a percentage. A query's score is the number of its golden chunks (the correct answers) found in the top k results, divided by its number of golden chunks. A match requires the retrieved chunk's stripped `original_content` to equal the stripped golden content exactly. The scores are summed, divided by the total query count and multiplied by 100.

```python
query_score = chunks_found / len(golden_contents)
total_score += query_score
# after all queries
total_queries = len(original_data)
average_score = total_score / total_queries
pass_at_n = average_score * 100
```